Claude Models on Google Cloud (Anthropic managed) and Claude Platform on AWS each differ from Claude Console in their support for the legacy Usage and Cost API. On the Google Cloud offering only the usage endpoint is available, so cost data comes from the Usage and Cost Analytics API (beta) or from the Cost page in the Claude Console. On Claude Platform on AWS, use the Usage and Cost Analytics API instead of the Usage and Cost API.